**`syncClaudeAiPlugins` and `syncClaudeAiSkills`**

`syncClaudeAiPlugins` and `syncClaudeAiSkills` turn off a behavior added in Claude Code 2.1.359 (January 5, 2027). On Bedrock, Vertex, Foundry and gateways, Claude Code was changed to also load the plugins and skills that Claude Desktop offers on the same computer, once Claude Desktop has 2.1.359 too. They remain even after Claude Desktop is uninstalled. To stop the loading, set both to `false`:

```json
{
  "syncClaudeAiPlugins": false,
  "syncClaudeAiSkills": false
}
```